**Inline scripts in Claude Code's critical-path check**

An inline script is a script handed to `sh`, `bash`, `zsh` or a similar POSIX shell through the `-c` flag. Claude Code's critical-path check, which protects directories such as the filesystem root and your home directory from `rm` and `rmdir`, looks inside these scripts. This command is an example:

```bash
bash -c 'rm -rf ~'
```

One warning applies when sandboxing is in use. Outside plan mode, and outside auto mode from v2.1.345, the sandbox's auto-allow mode can approve some removals that the check recognizes inside inline scripts, and no prompt appears.